**Our forward proxy doesn't decrypt TLS at all. Do I still need anything from the network team for a Claude Enterprise MCP tunnel?**

Yes, two requests apply to any forward proxy, intercepting or not. First, have them allow the tunnel stack's connections to Anthropic: `elm.relay.anthropic.com`, `maple.relay.anthropic.com`, and `api.anthropic.com`. Second, ask for no time limit and no size limit on the tunnel client's connections. Those are long-lived, and closing one ends the calls running on it.

Keep the scope in mind as well. Only the stack's connections to Anthropic use the configured forward proxy, so traffic to your MCP servers, the registry, and cosign's hosts doesn't go through it.